**How to Build Out a Tiered Science Plan, With and Without OpenSciEd**

Anthropic's `k12-lesson-differentiation` skill directs Claude to produce one teacher lesson plan covering below-, at- and above-level students. Its science reference sets a baseline for every lesson and extra requirements for classrooms confirmed to use OpenSciEd (OSE).

1. **Embed the five baseline elements inline.** Rule R5 calls for a formative check, an anchor activity, flexible-grouping language, per-level misconception notes and a sensemaking conflict prompt.

2. **Make the formative check concrete.** Write an exit ticket or a CER (claim, evidence, reasoning) check for the middle or end of the lesson, and place it in the phase where it occurs. An instruction to "circulate and observe" is not a check.

3. **Link grouping to that check.** Put a compact callout box in the lesson header that bases tier assignments on this lesson's evidence and leaves them open to revision during the lesson as formative check results come in.

4. **If OSE use is confirmed, add three more elements for every tier.** None of them is negotiable.
   - All tiers contribute to and revise the class consensus model. Below students work from a partial model template, At students from a blank model, and Above students extend the model to account for an additional case.
   - All tiers add to and reference the driving question board (DQB).
   - The CER structure stays consistent, and only the frame support changes. Below receives a sentence support, At receives the prompt alone, and Above has a counter-argument and rebuttal added.